The Anthropic webinar "From 0 to 1: How Zingage Built AI-Powered Home Care on Claude" includes live workflow demonstrations that show Claude automating home care work in real time. Under the topic "Scaling agentic AI in HCLS," it offers practical lessons for founders and operators who are building on Claude in healthcare. The session also has Q&A from both Zingage and Anthropic's Applied AI team.